Listeners of a community radio station noticed two different playlists published for the same autumn Sunday. The agent that builds them runs at 1:30 AM local time, and that was the night the clocks went back.

This is how scheduled deployments in Claude Managed Agents (beta) treat daylight saving changes. A scheduled deployment starts agent sessions when the local wall clock matches its cron expression. On a fall-back day, a time that occurs twice fires twice. On a spring-forward day, a time that never exists, such as 2 AM, is not triggered at all.

When a missed or duplicated run is unacceptable, there are two remedies: schedule outside the 1–3 AM local window, or use UTC. The station moves the job to 4:00 AM by giving the deployment this schedule:

```json
{
  "type": "cron",
  "expression": "0 4 * * *",
  "timezone": "America/New_York"
}
```